**`com.anthropic.claudecode` and the macOS managed settings path**

`com.anthropic.claudecode` is the macOS managed preferences domain for Claude Code. To connect Claude Code to Claude for Government (early access), an administrator can deploy a configuration profile that sets the managed settings' top-level keys, such as `forceLoginMethod` and `forceLoginGatewayUrl`, in this domain, with `env` as a dictionary of strings. The alternative is a JSON file holding the same keys at the path below. Use one of the two locations per device.

```text
/Library/Application Support/ClaudeCode/managed-settings.json
```